**Two loud failures and one quiet one**

On Claude 4.5 and earlier models, two kinds of Messages API request fail with status 400, and a third succeeds with a setting ignored. The failures come from whitespace at the end of the closing `assistant` text, or from pairing that text with `output_config.format` for structured outputs. The quiet case is `thinking.type` set to `enabled`: the Claude API raises no error and handles the request as though thinking were off. All three are limits on the prefill, the name for `assistant` text placed last in `messages`.